The Baseline step of the single-agent-loop-kit skill opens with a search for evals the team already has. Claude looks in eval directories, test suites that call the agent, CI jobs, golden sets, labelled transcripts and dashboards. Each one is noted with what it measures and whether it covers the whole system end to end or a single subagent. The resulting list goes into `single-loop/PLAN.md` under "Evals", together with gaps such as a rule nothing checks or a common path with no task. An empty search is a normal starting point and is written down as "none found, built in this step".